**Can I just repoint `anthropic` in the egress policy at our new proxy? The tunnel is already running.**

Hold off on that. On a running Claude Enterprise MCP tunnel stack, a new `networkPolicy.egress.anthropic` value in the Helm chart can cut the old pods' connections. Leave it as it is until a second egress policy change, and for now add the forward proxy under `mcpServers` with its `cidr` and `port`:

```yaml
mcpServers:
  - {cidr: 10.20.0.15/32, port: 3128}
```

Your own MCP servers must be listed there too. Only a new install gives `anthropic` the proxy's IP ranges and port from the start:

```yaml
anthropic: {port: 3128, cidrs: [10.20.0.15/32]}
```